**Many good answers, clear standards**

Ask a Claude app to explain a concept and any number of different replies could be acceptable, so there is no one target to match. The standards for a good reply can still be stated, and the same is true of summaries and email drafts. For such work, write the standards as a rubric and pass it, with the original input and the single output, to another Claude call that responds with a score and a brief reason. That setup is a model-graded pointwise rubric.